Rakuten is one of the companies Anthropic named as users of Claude Managed Agents, its suite of composable APIs for production-grade agents, in a post dated September 28, 2026. According to that post, Rakuten runs specialist agents across engineering, product, sales, marketing and finance, and each was deployed within a week.